**Unreadable blocks are never tested for edits**

Send Claude Fable 5.1 thinking to an older model unable to read it, and the Claude API drops the blocks without examining whether earlier messages were altered. This follows from sequencing in preserved thinking. Readability by the current model is settled before anything else, and only blocks that pass are compared against the preceding conversation. The first step is called the model check, and the step that gets skipped is the prefix check.